"Cannot find symbol," reports the compiler to a developer of a flight-school logbook app, who put two GitHub-related classes under one import path. One class hands an agent a repository, and the other swaps its token later. In the Claude Managed Agents part of the Java SDK (artifact `com.anthropic:anthropic-java`), these classes belong to different packages, one nested below the other:

```java
import com.anthropic.models.beta.sessions.BetaManagedAgentsGitHubRepositoryResourceParams;
import com.anthropic.models.beta.sessions.resources.ResourceUpdateParams;
```

`BetaManagedAgentsGitHubRepositoryResourceParams` describes a repository to mount on a new session and comes from `com.anthropic.models.beta.sessions`. `ResourceUpdateParams` carries a replacement authorization token for a repository that is already mounted, and it comes from `com.anthropic.models.beta.sessions.resources`. The second package matches the call that uses the class, `client.beta().sessions().resources().update(...)`. Both packages are in the SDK's beta namespace.